**Q: Two small things look different in the Claude Code VS Code extension: the button order for a broken MCP server, and how usage reset times are written. What changed?**

Both come from Claude Code 2.1.334. In the MCP servers dialog, a server that failed to connect now offers Reconnect before Authenticate, so Reconnect is the first of the two choices you see. Separately, usage reset times now follow VS Code's display language. That second change has a condition: it applies when the time format setting is left at its default. If you have not touched that setting, reset times match the language VS Code itself is displayed in.